"Meeting SDK (macOS) Pointers", a reference file in the partner-built Zoom plugin for Claude, lists three common question patterns for the Zoom Meeting SDK on macOS. They are worded as follows: "How do I choose default UI vs custom UI?", "How do I handle start/join flows with host privileges?" and "Which service/controller delegates must be registered first?" The file's path within the plugin is `skills/meeting-sdk/references/macos.md`, and the plugin is published in Anthropic's `knowledge-work-plugins` repository on GitHub.